Determining whether a driver is eligible for a quote takes questions, and in Anthropic's example car insurance chatbot Claude adjusts those questions as the customer's answers come in. Once the details are collected, Claude sends them to an API that generates quotes, then shows the customer the quote that comes back. Asking, adapting, submitting and presenting together form the task that the customer support agent guide names quote generation.